**Sonnet 4.5 with 1M context on the Max plan**

Sonnet 4.5 with 1M context was being removed from the Max plan, according to the Claude Code 2.1.49 release of February 19, 2026. Its replacement was Sonnet 4.6, which by then had 1M context as well. Users were asked to make the switch themselves in `/model`.

```
/model
```